Platform-specific detail for embedding Zoom meetings is split into separate guides: Android, iOS and React Native, then macOS, Windows and Electron, plus Linux, Unreal Engine and Web, where both the embeddable Component View and the full-page Client View are covered. Files such as `android/SKILL.md`, `electron/SKILL.md` and `linux/SKILL.md` hold these guides. The entry point linking to all of them is the `build-zoom-meeting-sdk-app` skill of the Zoom plugin in `anthropics/knowledge-work-plugins`.